**Q: We track sales in HubSpot. What can the small-business plugin's report builder get from it, and how is each number derived?**

The report-builder skill in Anthropic's small-business plugin uses HubSpot for pipeline and customer metrics, and it maps five metric families:

| Metric family | Where it comes from |
|---|---|
| Deal counts by stage | CRM deals search |
| Win rate, cycle time | Deals with close dates and outcomes |
| Weighted pipeline | Deal value times stage probability |
| New contacts, lead sources | Contacts with create date and source property |
| Deal owner performance | Deals grouped by owner |

The skill attaches a warning to this mapping: CRM deal values are forecasts, so a report that mixes CRM and accounting data takes revenue from the books.